Delivering an untrusted file as a tool result requires a file-reading tool, yet inserting one into `tools` partway through a Claude conversation counts as an edit. With no non-deferred tool already declared, the route is one request that moves the file's text, removes all earlier thinking blocks and adds an ordinary tool. With at least one non-deferred tool present, append the new tool marked `defer_loading: true` and announce it in a `tool_addition` block, under this beta:

```
anthropic-beta: mid-conversation-tool-changes-2026-07-01
```